**`LITELLM_MASTER_KEY`**

`LITELLM_MASTER_KEY` is the environment variable that supplies the master key in each example LiteLLM gateway configuration for the Claude for M365 Office add-ins. LiteLLM is a third-party proxy, and its `config.yaml` refers to the variable like this:

```yaml
general_settings:
  master_key: os.environ/LITELLM_MASTER_KEY
```

Set the variable before starting the proxy. Without a master key, a LiteLLM proxy accepts every request with no authentication.